**Updating a Claude project's tags is a merge and not a full replace, right? I only want to touch one key.**

Right. The Update Project Tags endpoint in the Claude beta API sets or removes tags by merging your changes into the tags the project already has. Any key your request doesn't name keeps its value, so sending a change for a single key leaves the others alone. To see the project's current tags, call `GET` on the same path:

```
GET  /v1/organizations/apps/projects/{claude_project_id}/tags   (retrieve)
POST /v1/organizations/apps/projects/{claude_project_id}/tags   (set or remove, merged)
```